The first install's own name and directory are what you use to remove it in a certificate option change on a Claude Enterprise MCP tunnel. This holds for early removal and for removal after the second install passes the setup page's tool call test. As part of the removal, an Owner revokes the first install's certificate authority (CA), provided that nothing else uses it. Revoking a CA that is in use makes requests fail.